**Q: If revenue already sits in the operating metrics part of the sheet, the EV/Revenue multiple should point at that cell and not get the number typed in again. Is that how Anthropic's comps-analysis skill handles it?**

Yes. The comps-analysis skill in the market-researcher plugin of Anthropic's financial-services repository has a cross-reference rule, marked critical, saying that valuation multiples must reference the operating metrics section and that the same raw data must never be input twice. The skill writes the multiple, which divides Enterprise Value by last-twelve-months (LTM) revenue, as follows:

```excel
EV/Revenue: =[Enterprise Value]/[LTM Revenue]
```

Its own example is that if revenue is in cell C7, the EV/Revenue formula should reference C7.